**CSV export of journal entries in Cowork**

Claude Cowork can export the journal entries from a bank reconciliation as a CSV file. The export is a follow-up request in the same conversation, made after the user has reviewed the entries. A sample prompt is: "These entries look correct. Please export them as a CSV file I can import." The resulting file is meant for import into the user's accounting system.